**Q: Odd one. I set a custom expiry when I first ran Terraform for our Enterprise Frontier Safeguards S3 storage. A teammate re-applied later and it's at 2,555 days. What happened?**

The later apply most likely left out `review_expiry_days`. With the Terraform file for Enterprise Frontier Safeguards (EFS) customer-owned storage on Amazon S3 (in beta), an apply that doesn't pass this value returns it to the default of 2,555 days, about 7 years. Pass `review_expiry_days` on every apply. The value sets when Safety Case files and your team's responses expire, and any new number also applies to files already in the bucket. If your chosen number is above 2,555, the reset lowers it, which can expire older files.